**Microsoft Foundry: how far does ZDR reach, and how do I know it's on?**

On Microsoft Foundry, zero data retention (ZDR) can cover the whole subscription. The same broad reach is possible on Amazon Bedrock, where the unit is the account, and on Claude Models on Google Cloud (Google managed), where it's the project.

As for knowing it's on, wait for your Anthropic account team to confirm. On any cloud platform, talk to them before you accept the terms for offering ZDR to your end customers, since they might need to set up access. An accepted set of terms isn't proof that ZDR is active there, so don't assume it until you have their confirmation.